Half the items on a chess-coaching app's roadmap have been crossed out. The product manager saw "Google Cloud" on the invoice and compared the roadmap with a list of Vertex AI's feature limits. The app's Python requests, however, go to `claude.googleapis.com`, which identifies Claude Models on Google Cloud (Anthropic managed) rather than Google-operated Vertex AI.

The list was the wrong one. This platform should be treated as the Claude API: what holds there holds here, except where a platform difference or a feature-availability difference is documented. The lack of MCP tunnels and of most of the Admin API are two such exceptions. Vertex AI's limits don't apply, and `AnthropicVertex` is the wrong client. The app uses the beta `AnthropicGoogleCloud` client with unprefixed model IDs such as `claude-opus-5-6`, and each roadmap item should be rechecked against this platform's own feature availability.